**My stream parser saw the same `index` used twice: once for a block that got cut off and once for a `fallback` block. Is the stream corrupt?**

The stream is fine. When a Claude API request uses server-side fallback together with Resumable Messages (beta, header `resumption-2026-10-08`), a block interrupted by the refusal closes with `incomplete: true`. Leave that block out, and the `fallback` block then takes its `index`.

That mirrors what ends up in `content`. Blocks that the refusing model completed stay there, while an incomplete block does not. If your interface already rendered the partial block, remove it from the display. Update the parser to drop any block flagged `incomplete: true` and to accept the `fallback` block at that position.